Priya maintains a backend service that summarizes insurance claims. Her old config file has a field capping how many tokens the model may spend reasoning before it answers, and after moving to Claude Sonnet 5.5 she cannot find where that number goes.

It goes nowhere. Claude Sonnet 5.5 has no thinking token budget (`budget_tokens`). Its extended thinking, the step-by-step reasoning Claude does before the final answer, is adaptive: the model decides how much to think for each request. The control she does have on the Claude API is effort, which trades thinking depth against latency and cost. It accepts `"low"`, `"medium"`, `"high"` (the default), `"xhigh"` or `"max"`. In the Python SDK:

```python
import anthropic

client = anthropic.Anthropic()
response = client.messages.create(
    model="claude-sonnet-5-5",
    max_tokens=16000,
    thinking={"type": "adaptive"},
    output_config={"effort": "medium"},
    messages=[{"role": "user", "content": "Summarize this claim: ..."}],
)
```

Priya replaces the numeric cap in her config with one of those five strings.